**Automount paths and Claude Code artifacts on macOS or Linux**

An automount path such as `/net/<host>/page.html` names a network host, so Claude Code won't publish an artifact from it and answers `Not published: that file is on a network share`. On macOS or Linux, the fix is to mount the share at a directory, for instance one under `/mnt` or `/Volumes`. Then have Claude publish from the mounted path in place of the automount path.